**What a narrated coding agent costs**

A developer maintains a game-modding tool whose coding agent runs on Claude Opus 5.6. Players want to hear the agent's plan before it starts working, and he needs to know how that affects his token budget. The system prompt text that Anthropic suggests is:

```text
Before you start, tell the user in a sentence or two what you plan to do. While you work, give the user a short update alongside your next tool call whenever you start a major new part of the work, change your plan, or launch something slow.
```

In Anthropic's testing, Claude Opus 5.6 reliably shared its plan first once this text was added. It also used about 10 percent more output tokens, which gives him a figure to plan around. Without the text, the model can begin calling tools before stating a plan.